# Runbook: collecting reports when a self-hosted worker lets go of a session

Use this procedure for Claude Managed Agents (beta) agents that produce files in a `self_hosted` environment, where your worker process runs the tools.

## Before deployment: fix the pickup location

Write a directory's full path into the agent's system prompt. The worker's file tools must be able to write there.

* With any worker, use a folder inside the working directory. If that is `/workspace`, `/workspace/outputs` works.
* With a Python, TypeScript or Go SDK worker only, an outside folder is possible once it is listed in `allowed_roots` (TypeScript: `allowedRoots`; Go: `AllowedRoots`).

## At pickup: find out why the worker finished

1. The session ended.
2. You stopped the session's work item.
3. The session stayed idle as long as the worker's idle limit.

Case 3 leaves the session open. A new event, such as a user message, gets it claimed again by this worker or another, which downloads the attached memory stores afresh.

## If workers let go too early or too late

| Worker | Starting limit | Setting |
| --- | --- | --- |
| `ant` CLI | 60 seconds | `--max-idle` |
| SDK `EnvironmentWorker` | 60 seconds | `max_idle` (TypeScript: `maxIdleMs`; Go: `MaxIdle`) |
| `cma-sandboxes` Helm chart | 30 minutes | `sandbox.idleTimeout` |

On `EnvironmentWorker`, a five-minute wait is `300` in Python, `300_000` in TypeScript and `anthropic.Ptr(5 * time.Minute)` in Go. Disabling the limit takes `None`, `0` and `new(time.Duration)` respectively.

A worker that holds an idle session past its limit may be behaving correctly: idle time with a `requires_action` stop reason isn't counted.